**Q: Checking before I edit: when a gate in a Claude for Legal skill has an exemption, the heading should state the gate and the exemption goes underneath it. Is that the intended order?**

Yes. The contributing guide for anthropics/claude-for-legal asks contributors to write the gate header so that the gate is default-on. Where an exemption exists, the heading is phrased as the gate, and the exemption is narrowed in a sub-bullet. The guide rules out the reverse arrangement.

Its stated reason concerns later maintenance of the skill text: "A load-bearing parenthetical is a bug waiting to be reintroduced by the next edit." Keeping the gate in the heading means the rule doesn't hang on an aside.